**Q: My MCP webhook endpoint just got a POST with no `eventId` and no `data`. Is the server broken?**

Probably not. In the MCP Events extension (SEP-3415, created 2026-10-05, status Final), a server using webhook delivery POSTs two kinds of body to your callback URL. A body with a top-level `type` field is a control envelope, a protocol message about the subscription that carries `type` in place of `eventId` and `data`. A body without that field is an `EventOccurrence`, an ordinary event. Branch on the presence of `type`. The three envelope types look like this:

```
{"type":"gap","cursor":"<fresh>"}
{"type":"terminated","error":{"code":...,"message":...,"data":...}}
{"type":"verification","challenge":"<nonce>"}
```

`gap` reports that events were skipped, `terminated` reports that the subscription has ended, and `verification` asks your endpoint to prove that it wants deliveries.